Letting Claude choose when to think and how much is called adaptive thinking in the Claude Messages API, requested with the type `"adaptive"`. Manual extended thinking uses `"enabled"`, and the remaining types are `"between_tools"` and `"disabled"`. All four are values of `type` in the `thinking` body parameter:

```json
{"thinking": {"type": "disabled"}}
```

Neither the set of accepted types nor the result of leaving the parameter out is the same everywhere, because both depend on the model being called.